A new hire on an e-commerce team has been told to get the back-office assistant running on her laptop. She wonders whether she has to install a separate command-line tool first, and whether she needs a key when she is already logged in to Claude Code.

For the `merchant_agent_sdk` package in Anthropic's anthropics/commerce-agents repository, setup is one script: `scripts/install.sh` installs the package with its dependencies. A separate CLI install is unnecessary, because the `claude-agent-sdk` package bundles the CLI that it starts. Two kinds of credentials work: an `ANTHROPIC_API_KEY`, or a Claude Code installation that is already authenticated, which covers her case. Other platforms are described in `docs/deployment.md`.